**Q: The text on my busy rows in Claude Code's agent view keeps changing. I assume every change is a model call, so am I paying for constant requests?**

No, the frequent updates aren't model calls. In agent view (`claude agents`, a research preview), the row text of an actively working session refreshes at most once every 15 seconds. Those refreshes come from the session's own recent output, and no model request is sent for them.

The Haiku-class model that writes row summaries gets involved at two moments. It writes a fresh summary whenever a turn ends. During a long turn, it also rewrites the summary every few minutes, so a busy row doesn't keep displaying an outdated description. Each of those summaries is one short request.